Suppose an async tool call on the Claude API is in progress when compaction at a token threshold takes place. From then on, the call and its most recent result should stay as they are in `messages`, or `Messages` for C# and Go code, and any further results go in new blocks. Editing or deleting the call afterward is one way to trigger the thinking block error that includes `The block is bound to a different conversation`.